**Onboarding conversation: what appears once delegation starts**

A new engineer had created an agent on Claude Managed Agents (beta, header `managed-agents-2026-04-01`) with the Python SDK and brought questions to a colleague.

```python
lead_agent = client.beta.agents.create(
    name="Engineering Lead",
    model="claude-opus-5-6",
    system="You coordinate engineering work. Delegate code review to the reviewer agent and test writing to the test agent.",
    tools=[{"type": "agent_toolset_20260401"}],
    multiagent={
        "type": "multiagent_20261001",
        "subagents": {
            "type": "enabled",
            "predefined_agents": [
                {"type": "agent", "id": reviewer_agent.id},
                {"type": "agent", "id": test_writer_agent.id},
            ],
        },
    },
)
```

**New engineer:** I listed two agents. Will the session have exactly three threads?

**Colleague:** The count isn't fixed up front. Your lead reports in the primary thread, which is the session-level event stream, and additional threads get spawned at runtime as it delegates.

**New engineer:** Only for my reviewer and test writer, though?

**Colleague:** Not necessarily. The `multiagent_20261001` type enables inline agents and dynamic workflows by default, and you turned off neither. The lead can define an inline agent, an unsaved helper that uses the lead's model, tools, MCP servers, and skills. It can also write a workflow, a program that runs many agents in the background, and that run creates threads too.

**New engineer:** Does the reviewer share the lead's conversation?

**Colleague:** No. Each agent runs in its own session thread, a context-isolated event stream with a separate conversation history.

**New engineer:** Then are the files separate as well?

**Colleague:** Those are shared. All agents in the session have the same sandbox, filesystem, and vault credentials, so the test writer and the reviewer work against the same files.

**New engineer:** Can I deploy this definition on Amazon Bedrock?

**Colleague:** Not with this type. Bedrock's `multiagent` block takes only `coordinator`.